**Running Claude Code Action v1.0 without an @claude mention**

Scheduled tasks and pull request automation need the action to start right away, without a person typing @claude in a comment. With `anthropics/claude-code-action@v1`, supplying a `prompt` input under `with:` produces this behavior. Version 1.0 detects its mode automatically, and the presence of `prompt` is the condition that makes it execute immediately instead of waiting for mentions. The name of the mode chosen in this case is automation mode.